The RainFocus connector lists two analytical uses among its capabilities for RainFocus-powered events. First, Claude can check session attendance and interest data in order to spot demand patterns across sessions. Second, Claude can identify scheduling conflicts, either across speakers or across sessions. Both uses are named on the connector's page in the Claude marketplace on claude.com.